On-call engineer Ravi keeps getting one alert, "search failed", from a market-monitoring bot built on Claude. The alert never says why, so every incident starts with guesswork.

The Claude Messages API gives the reason. When the web search tool fails, the `content` of the `web_search_tool_result` block is a `web_search_tool_result_error` object instead of an array of results, and its `error_code` is one of six values: `invalid_tool_input`, `unavailable`, `max_uses_exceeded`, `too_many_requests`, `query_too_long` or `request_too_large`.

Ravi can put the code into the alert and count incidents per code. If `max_uses_exceeded` dominates, the optional `max_uses` number in the web search tool definition is the setting to review. In Python, on the parsed JSON response:

```python
for block in response["content"]:
    if block["type"] == "web_search_tool_result" and isinstance(block["content"], dict):
        print("web search error:", block["content"]["error_code"])
```